**Capacity planning for Claude batches: which limits apply to our Workspace, and is the spend limit exact?**

Plan around two limits. The first is rate limits, which the Message Batches API applies in two places: to the HTTP requests you make to the Batches API, and to the number of requests within a batch that are waiting to be processed. The second is the spend limit configured for your Workspace in the Claude Console, and for batches it isn't exact. Batch work runs concurrently and at high throughput, so batches might go slightly over the configured amount. Allow for that small overshoot when you choose the figure.